To have `@` file mentions in Claude Code pass along only file paths, leaving Claude to open the files with its file tools instead of receiving their contents directly, use the environment variable introduced for this purpose in the 2.1.299 release of October 14, 2026. Its name is `CLAUDE_CODE_DISABLE_FILE_MENTIONS`, and the mentioned files remain readable to Claude through those tools.